`io.modelcontextprotocol/subscriptionId` is a `_meta` key that appears on every notification delivered on a Model Context Protocol (MCP) subscription stream in specification version 2026-07-28. Its value is the JSON-RPC `id` of the `subscriptions/listen` request that opened the stream, so a request with `"id": 1` produces subscription ID `1`:

```json
"_meta": {
  "io.modelcontextprotocol/subscriptionId": 1
}
```

On stdio, where all messages share a single channel, clients MUST use this field to correlate notifications with the subscription they originate from.